Legora is described on Anthropic's Problem Solvers page as the AI-native operating system where legal teams can autonomously plan, execute, review and complete complex legal work end-to-end. Its co-founder and CEO is Max Junestrand, who says that interpreting law is one of the oldest jobs in the world. Legora is one of six companies building on Claude that the page features.